Promise chains are marked "Bad" and async/await "Good" in the JavaScript/TypeScript rules of Anthropic's standard plugin example:

```javascript
// Good
async function fetchUserData(userId) {
  const user = await db.getUser(userId)
  const orders = await db.getOrders(user.id)
  return { user, orders }
}
```

The same guide bans `var`, makes `const` the default with `let` for reassignment, and asks for function expressions such as `const calculateTotal = (items) => {...}` for consistency. It is `references/style-guide.md` of the `code-standards` skill in the made-up `code-quality` plugin, from plugin-dev in anthropics/claude-plugins-official.